Lucia types "Help me plan a trip" into Claude and braces for a round of follow-up questions that she'll have to answer in long sentences. A set of clickable choices shows up at the bottom of the chat instead.

These are interactive inputs. When Claude needs more information before it responds, it may present options to click or tap: multiple choice questions, multi-select options or a ranking interface. For her trip, Claude might ask her to select a budget range from a set of options, choose the activities that interest her from a list, and rank priorities like cost vs. comfort vs. location.

She won't see them every time. Whether interactive content is available may vary with the type of question and the information available. When the options do appear, Lucia can still type a response if she prefers.